**What a user does after IT swaps a plugin's connector**

Hana, a financial analyst who also writes small scripts, was tired of signing in twice to the same reporting connector in Claude Desktop on 3P (third-party): once for Code and once for the rest of the app. IT now says it has replaced the connector with its own version, and she wants to know where to sign in.

Her administrator added an entry to `managedMcpServers`, the list of MCP servers an organization manages, with the plugin server's `url` and an `oauth` field. Claude Desktop uses that entry in place of the plugin's remote MCP server.

Hana opens **Plugins**, finds the entry's name under **From your organization**, clicks **Add** next to it, and signs in. That one sign-in covers tasks, chats, and Code sessions. Each colleague does the same for themselves.